To find out what your skill lacks before it can become an agent, an AI that pursues a goal by itself, have Claude show you the difference visually. Tell Claude that you want to turn the skill into an agent and first want to understand how they differ, then request a comparison of their anatomies, with both aimed at the same objective. The parts that appear only on the agent's side are the additional pieces needed. This comparison exercise appears in AI Fluency for Scientists (beta) on Claude Academy.